**The check ran, but the turn still ended**

Wei, a data engineer, has Claude Code return results in a fixed JSON shape for his pipeline to parse. He also has an end-of-turn script that sends Claude back when a row count looks wrong. His log shows that the script ran and objected, yet the turn finished.

The script is a `Stop` hook, which runs when the main agent has finished responding. Ordinarily it keeps Claude working by blocking, with `decision: "block"` or exit code 2, or by returning an instruction in `additionalContext`.

Structured output is an exception. When Claude returns structured output that matches the JSON schema, the `Stop` hook does run, but the turn can end even if the hook blocks or returns `additionalContext`. Wei therefore cannot count on the hook to hold the turn open. He moves the row-count check into his pipeline, after the result arrives.